When a whole team should have access to a Claude Code mod, and each person working in a shared repository should get the same source of plugins, two steps cover it. First, list the mod in a marketplace you run, for example a private repository with a directory per plugin. Second, register that marketplace in the shared repository's settings, which adds it for all who work there.